**I'd assumed the Granola plugin could manage folders as well as list them. Is that so?**

It is. The Granola plugin for Claude has five folder tools, and only one of them is named for listing. The full set in the Claude Marketplace listing is `list_meeting_folders`, `create_folder`, `update_folder`, `add_note_to_folder` and `remove_note_from_folder`. Going by their names, they cover listing your Granola folders, making a new one, changing an existing one, and putting a note into a folder or taking it out. The listing's description separately mentions that you can browse your Granola folders through Claude.